The new look in Claude is a redesigned layout for Claude on the web and for Claude Desktop. It changes where things sit, for example by arranging the sidebar around Pinned, Sections, Recents, Projects, Library and Explore. It does not change what a person has: chats, projects, artifacts, plan and models all stay the same after the switch. The new look is in beta and is rolling out gradually on Free, Pro, Max and Ultra plans.